**I have quarterly reports full of charts. Should I run my own text extraction first, or can the Claude API take the PDF?**

The Claude API has PDF support, which Anthropic described as processing PDFs to analyze both text and visual content within documents. Extracting only the text yourself would leave out the charts, which are visual content.

The feature rolled out in three steps. It arrived on November 1, 2024, for use with the new Claude Sonnet 3.5. On November 13, 2024, it was extended to all Claude Sonnet 3.5 models. On December 17, 2024, PDF support became available without a beta header.